**Q: When I pass a Bedrock ARN as the model in Claude Code, the slash has to be escaped as `%2F`, correct?**

Not since version 0.2.125. That release of Claude Code made a breaking change: a Bedrock ARN (Amazon Resource Name) passed to `ANTHROPIC_MODEL` or `ANTHROPIC_SMALL_FAST_MODEL` should no longer contain an escaped slash. Write a plain `/` where you previously wrote `%2F`.

If your configuration dates from before that version, check your logging setup too. Version 0.2.125 removed `DEBUG=true` and replaced it with this setting, which logs all requests:

```bash
ANTHROPIC_LOG=debug
```